**We're a Google Workspace shop, and Google speaks OIDC, so I assume it works as the identity provider for Claude Desktop's gateway sign-in. Right?**

It doesn't, and you shouldn't use Google Workspace as the identity provider for Claude Desktop's LLM gateway single sign-on. Google's token endpoint demands a client secret, even when you create the client with the **Desktop app** type. Claude Desktop sends no client secret in this sign-in, so it can't meet that demand.

The providers that fit this setup are Microsoft Entra ID, Okta, and other OpenID Connect providers that work without a client secret. If your users need to sign in with Google accounts, use a gateway that runs its own sign-in instead, such as a Claude apps gateway.